**`file.id` on an upload result**

`file.id` is the identifier on the object that `client.files.upload` returns in the Anthropic Ruby SDK. It connects the Claude Files API to the Messages API: a later message request names the stored file by passing this value as `file_id`.

```ruby
require "pathname"

file = client.files.upload(
  file: Anthropic::FilePart.new(Pathname("report.pdf"), content_type: "application/pdf")
)

block = { type: "document", source: { type: "file", file_id: file.id } }
```

Both the upload and this reference assume SDK 1.64.0 or later, where `client.files` needs no beta header.